A Java team evaluating Claude in February 2025 would have found an official client library at beta stage. That status began on January 31, 2025, ending an alpha period that had started with the library's release on December 17, 2024. The library is Anthropic's Java SDK for the Claude API, hosted at github.com/anthropics/anthropic-sdk-java.